Kenji avoids frameworks. His chord-diagram widget for guitar students is one HTML page and one plain script, and he wants to know the minimum startup code that lets it receive his tool's output inside Claude Desktop.

The widget is an MCP App, an interface shown for an MCP tool call. In vanilla JS, he imports `App` from `@modelcontextprotocol/ext-apps`, creates an instance, registers handlers, and connects last:

```javascript
import { App } from "@modelcontextprotocol/ext-apps";

const app = new App({ name: "My App", version: "1.0.0" });

// Register handlers before connecting
app.ontoolresult = (result) => {
  // Handle tool results
};

await app.connect();
```

The final call establishes communication with Claude Desktop. If Kenji leaves it out, `app.ontoolresult` is never invoked, and a missing `app.connect()` is one of the usual reasons that an app stays invisible under a visible tool call.